**`continuation_excluded` in fallback credit**

`continuation_excluded` is a fallback credit (beta) outcome reason that the Claude API never returns, so there is nothing to handle. It would cover a retry that continues the refused response for a request that can't be continued, and that case is a 400 error in both redemption modes, `strict` and `best_effort`. A related case is a continued response whose credit token fails. There, `strict` gives a 400 error, and `best_effort` gives a 400 error on models that reject prefill.